An in-house counsel remembers the client's name on a Consilio engagement but not where the relevant files sit, and he needs every document that mentions a particular supplier.

With Aurora, the read-only connector for Consilio data in the Claude marketplace, he can work through this by asking Claude. First, he asks Claude to find the matter, which is the Consilio record he is after; Aurora supports finding one either by client or by alpha-code, so the client's name is enough. Next, he asks Claude to list the workspaces inside that matter. Finally, he asks Claude to run a full-text search across documents for the supplier's name. These three requests, finding a matter, listing its workspaces and searching document text, are the tasks that Aurora's listing gives as examples of what a user can ask Claude to do.